**Annotated commit log: a fictional weather bot on the Claude Messages API**

The commits are invented. The platform changes behind them are real.

**2024-10-04: "Stop the bot from firing several lookups at once"**
Parallel tool use means Claude calls more than one tool in a response. A day earlier, on October 3, 2024, the Claude API had added a switch to disable it. The commit put this setting in the `tool_choice` field, which ensures Claude uses at most one tool:

```
disable_parallel_tool_use: true
```

**2024-10-09: "Delete message-merging helper"**
The helper joined back-to-back messages from the same role to avoid an error. As of October 8, 2024, the Messages API combined consecutive `user` or `assistant` messages into a single message itself.

**2024-10-09: "Remove placeholder first message"**
The bot greets people first, so the code had inserted a dummy `user` message ahead of the greeting. The October 8 update also ended the requirement that the first input message be a `user` message.

**2024-10-23: "Note computer use in ideas file"**
On October 22, 2024, Anthropic-defined computer use tools were added for use with the new Claude Sonnet 3.5. The bot did not adopt them.

**2025-01-16: "Prefill replies; simplify cache logic"**
Two changes had landed on January 15, 2025. Prefilling, or writing the start of Claude's response yourself, became possible when using tools. In prompt caching, a cache breakpoint began to read from the longest previously cached prefix automatically.